An agency builds recipe assistants for several grocery brands and keeps each client's work in a separate workspace of the Claude Console. One contract has ended. A developer goes to retire that client's link to a private product catalog server, but the link is missing from the list on screen.

A likely cause is that a different workspace is selected. The link is an MCP tunnel, a research preview feature of Claude Platform that routes traffic to MCP servers in a private network. Tunnels are workspace-scoped: each belongs to the workspace that was selected in the Console when it was created.

On the **MCP tunnels** page (`platform.claude.com/workspaces/default/resources/mcp-tunnels`), she first uses the workspace picker in the sidebar to select the client's workspace. Then she opens the tunnel's row menu and selects **Archive**. This step needs the organization's admin role, and it is permanent.